**Q: Sketching the agent loop for a Claude Messages API app with web search and a few client tools of our own. Which stop reasons mean "send another request," and do they get the same handling?**

Two stop reasons call for a follow-up, and each needs its own branch.

With `stop_reason: "pause_turn"`, the API paused a long-running search turn. Send the paused assistant message back unchanged in a new request. If the request enables Resumable Messages (beta), continue with the response's resumption token.

With `stop_reason: "tool_use"`, Claude may have called web search and one of your client tools in the same group of parallel tool calls. In that case the search has not run yet. Return the client tool results, and the API runs the search in the next request.